"Solve, don't defer" asks scripts in an Agent Skill on Claude Platform to handle their own error conditions, so that a crash is not left for Claude to sort out. In this Python example, a missing file is created with default empty content and an inaccessible file falls back to a default. Each branch prints what happened and returns `""`.

```python
def process_file(path):
    """Process a file, creating it if it doesn't exist."""
    try:
        with open(path) as f:
            return f.read()
    except FileNotFoundError:
        print(f"File {path} not found, creating default")
        with open(path, "w") as f:
            f.write("")
        return ""
    except PermissionError:
        print(f"Cannot access {path}, using default")
        return ""
```